The backend of a slide-deck builder talks to Claude through more than one cloud. It carries a lookup table that decides, for each model and each platform, whether to attach an opt-in header for streaming around tool calls. Every new model means another row and another chance to get it wrong.

The feature behind that table is fine-grained tool streaming, and the table is no longer needed. On February 5, 2026, fine-grained tool streaming stopped requiring a beta header, the request header that opts into a beta feature, on any model or platform.

Because the change had no model or platform exceptions, the developer can delete the conditional logic for this header everywhere. The change covered fine-grained tool streaming only, so headers that the backend sends for features still in beta should stay.